**Q: A workflow run's thread delivered its result while one of its scripts was still going. Does that script keep running?**

No. In Claude Managed Agents (beta) with async tools, when the server accepts the result of a workflow run's thread, it ends the thread's scripts and closes their calls. A stop other than the budget has a similar effect: it fails the thread, ends its scripts and closes its open calls, even calls that wait on you.

Handle late answers with care, since a result that you send for such a call can return 400 once the server has archived the thread. Apart from these two rules, a run's thread follows the rules for a subagent's thread.